**When a recurring Claude post in Slack needs a new time or a break**

Say the morning summary Claude posts in your Slack channel arrives too early, or a weekly recap is no longer wanted. Tell Claude in plain words, naming both the job and the adjustment. "Move the standup summary to 10am Pacific" shifts the schedule, while "disable the Friday rollup" switches that job off. Pausing follows the same pattern of name plus change. In Claude Tag these recurring jobs are called routines, and this is how members of a channel reschedule, pause or stop them.